The tool schema is where structured intent belongs in an application built on the Claude API. It defines the shape of the arguments that Claude sends when calling a tool, so a decision reaches the application as a JSON object inside a `tool_use` block. A regex written to extract a decision from Claude's prose is a clear warning sign: that decision should have been a tool call, and the structure being recovered by parsing should move into the schema.